**Giving Claude instructions for an incidents channel**

An on-call team in a Claude Enterprise organization wants Claude active in its Slack incidents channel and replying in threads. In Terraform, `enabled = true` switches Claude on, `instructions` holds the guidance, and Slack's own workspace and channel IDs identify the channel.

```hcl
resource "anthropic_beta_claude_tag_slack_channel" "incidents" {
  slack = {
    workspace_id = "T01ABCD2EFG"
    channel_id   = "C0123456789"
  }

  settings = {
    enabled = true

    instructions = <<-EOT
      Answer in the thread of the alert or report you're asked about.
      Lead with what's broken and who's affected, then the next step.
    EOT
  }
}
```

The values take effect with `terraform apply`, which irreversibly clears omitted settings on a previously configured channel. The resource, built on the beta Claude Tag API, is `anthropic_beta_claude_tag_slack_channel`.